Every one of the 50 rows in a results table shows the same response time, and several show no token data at all. The developer, who builds a Claude-powered trivia-question generator for pub quiz hosts, is about to paste the averages into a team update.

Those numbers need a sanity check first. In an eval of a Claude app, where each row records one test input and its graded output, every metric on every row should be both present and plausible before any number is reported. Four patterns are almost never real measurements:

- a `cost_usd` of `$0.00`
- a `latency_s` of `0.0`
- an empty `usage`
- a metric that is a flat constant across all cases

The trivia table shows two of them, the constant latency and the empty `usage`. The developer should stop, leave the update unsent, and find the cause before presenting anything in chat or in a report.